**Q: Adding Skills to an existing manual loop on the Claude API. Today I pass just the container ID. Does that line change?**

**A:** Yes. With Skills, the `container` parameter becomes an object that carries both the ID and the skills list:

```python
container={"id": <id>, "skills": [...]}
```

Put the last `container.id` you received in `id`, and your Skills in `skills`. The rest of the rule stays the same: once a response has a code execution `container`, send it on every later request, and keep the stored ID when a response comes back without one. If you resume a turn that stopped with `pause_turn` and omit the ID, it runs in a new container and the files written before the pause are lost.